**Q: I thought only the Primary Owner could change Claude's session security settings. Do I have to go through her every time?**

Not necessarily. On Claude Enterprise plans, three groups can configure session security settings such as Shortened session length, the control that caps how long users stay signed in. Those groups are Primary Owners, Owners, and members with a custom role that has the Identity & Access permission set to "Can manage." If you hold such a custom role, you can make the change yourself without being an Owner. The feature is also available in the Console, where Console Admins manage it.